Sam joined an operations team last week. In the team's Slack channel, the assistant's replies always arrive in a terse format, and Sam suspects a colleague set some rule months ago. Nobody remembers exactly what it said.

Claude Tag, Claude working in a Slack workspace, saves standing instructions to channel memory, and those instructions apply to every person's threads in that channel. To see what is stored, Sam asks Claude in that channel:

```text
@Claude what do you remember about this channel?
```

The same question is useful right after someone sets a new instruction with a message beginning `@Claude remember for this channel:`, because it verifies that the instruction was saved.